Three long documents land on Priya's desk in the same week: a bid request from a hospital network, a list of security questions from a retailer, and an investor's background questionnaire. She needs drafts soon, and she needs to know where each drafted answer came from.

Loopio's Claude Marketplace listing addresses this under the heading "Faster Responses." According to the listing, the Loopio plugin helps users respond faster to entire RFPs (requests for proposal), security questionnaires and DDQs (due diligence questionnaires) by using approved content. Users can track progress and review results, and they have visibility into the content sources that answers are drawn from. For Priya, that means she can check the origin of an answer while she reviews it. The plugin requires an active Loopio subscription.